Suppose existing Java code sets a support bot's instructions with `.system(String)` and the team now wants those instructions cached by the Claude API. That overload has no place for cache control, so the call has to change. Put the instructions in a text block, attach a `CacheControlEphemeral` marker to it, and wrap the block in a list. The Claude Java SDK method that accepts this list of `TextBlockParam` objects is `.systemOfTextBlockParams(...)`.

```java
TextBlockParam instructions = TextBlockParam.builder()
    .text(supportInstructions)
    .cacheControl(CacheControlEphemeral.builder().build())
    .build();

MessageCreateParams params = MessageCreateParams.builder()
    .model("claude-opus-5-6")
    .maxTokens(16000L)
    .systemOfTextBlockParams(List.of(instructions))
    .addUserMessage("How do I reset my password?")
    .build();
```